**Q: I figured an open-ended "how is this account doing?" would get the most useful answer from Claude Cowork. How do I get a clear status I can take to my leadership?**

Give it a fixed set of answers instead of an open question. Writing "red, yellow, or green" in the prompt makes Claude Cowork commit to one status for the account rather than hedge. Then ask for the status "with the reason", for example "call it red, yellow, or green with the reason in one or two sentences". Having the reason attached makes the health call defensible when leadership asks why an account got its rating.